**Q: I'm writing one helper that picks the Claude Mythos 5 model ID per provider. How many branches does it need?**

Two are enough. Amazon Bedrock is the only platform where Claude Mythos 5 has a different ID:

```
Amazon Bedrock:    anthropic.claude-mythos-5
Other platforms:   claude-mythos-5
```

The default branch, `claude-mythos-5` with no prefix, covers four platforms: the Claude API, Microsoft Foundry, Claude Models on Google Cloud (Google managed) and Claude Models on Google Cloud (Anthropic managed). Both Google Cloud options take the same string, so they don't need separate cases. The Bedrock branch adds `anthropic.` at the front. Keep in mind that Claude Mythos 5 is available only to organizations verified through Anthropic's verification programs.